**Q: We don't have a pager hooked up to the On-Call Kit. I figure a Slack @-mention at night works just as well?**

No. The `ONCALL.md` template in Anthropic's On-Call Kit warns that Slack @-mentions don't penetrate Do-Not-Disturb, so an @-mention fallback is "business-hours-grade coverage". It lists this as a known limitation the team accepted.

Fallback alerting applies whenever a page-severity finding cannot page, either because no pager is bound or because the page call fails. Claude then does one of three things: @-mentions the escalation group in the channel, posts to an always-watched channel, or holds the finding for the morning log. Your team picks the option during the setup Interview, and it is never improvised mid-incident.